The community marketplace, third-party marketplaces, and local development marketplaces all have plugin auto-update off by default in Claude Code. That is the default for most marketplaces outside the on-by-default group, which consists of marketplaces added from claude.ai and the official marketplace names other than `knowledge-work-plugins` and `first-party-plugins`. Auto-update is the per-marketplace setting that keeps installed plugins current automatically.